# Which Claude Cookbooks Recipe Fits the Task? A Decision Guide

The Claude Cookbooks (GitHub repository anthropics/claude-cookbooks) group their recipes by category. This guide matches common tasks to four of those categories.

**You need to sort, condense or ground text.** Go to Capabilities. It covers classification of text and data with Claude, text summarization, and retrieval augmented generation, which means enhancing Claude's responses with external knowledge.

**You want Claude to work with external tools and functions.** Choose Tool Use and Integration, which teaches how to extend Claude's capabilities that way. Three notebooks are listed:

- a customer service agent, `tool_use/customer_service_agent.ipynb`
- calculator integration, `tool_use/calculator_tool.ipynb`
- SQL queries, `misc/how_to_make_sql_queries.ipynb`

**You have a specific outside data source in mind.** Retrieval augmented generation appears a second time under Third-Party Integrations, where it supplements Claude's knowledge with external data sources. The two sources covered are vector databases (Pinecone) and web pages. The category also has a guide to creating embeddings with Voyage AI.

**Your input is an image.** Multimodal Capabilities has four vision notebooks: getting started with images, best practices for vision, interpreting charts and graphs, and extracting content from forms.

**Your output should include an image.** Stay in Multimodal Capabilities and open `misc/illustrated_responses.ipynb`, which uses Claude with Stable Diffusion for image generation.

Folder names do not always match category names. The SQL notebook is listed under Tool Use and Integration and the image generation notebook under Multimodal Capabilities, yet both files sit in the `misc` folder.